**Which column measures happiness?**

A marketing manager, Lucien, sees the lists of numbers that his team stores for each customer comment in their Claude-based search tool. He asks the engineer to point out the position that measures how happy a comment is, so that he can chart it in a spreadsheet.

The engineer can't point to one. Those lists are text embeddings, generated by an embedding model such as `text-embedding-005`, which the Claude Academy course uses on Vertex AI. Each number is essentially a score for some quality of the input text, but it is not known what each specific number represents. The embedding model learns these features during training, and they are not explicitly labeled or interpretable. Descriptions such as "how happy the text is" or "how much the text talks about oceans" are only conceptual examples. The numbers are useful for comparing one text with another mathematically.